Still served but not preferred for new work: that describes the Fable and Mythos releases one step before 5.2 on the Claude API. A new service should prefer `claude-fable-5-2`, or `claude-mythos-5-2` when the organization is verified. An application already built on the previous versions can go on calling them by their own IDs, `claude-fable-5-1` for Claude Fable 5.1 and `claude-mythos-5-1` for Claude Mythos 5.1.